**Anthropic Foundry SDK for TypeScript: location and first release**

The Foundry SDK is one of the packages in Anthropic's TypeScript SDK repository, `anthropics/anthropic-sdk-typescript`. It lives in the `packages/foundry-sdk` directory of that repository. Version 0.2.0, released on 2025-11-18, was the release that added the Foundry SDK, and adding it was the one feature listed for that version. The next feature release, 0.3.0, followed on 2026-06-05.